**Nested subagents and their model**

A nested subagent in Claude Code is one spawned by another subagent, its parent. By default it runs on the parent's model, and setting its `model` field to another model changes that. Consider a main conversation on Opus that starts a reviewer subagent on Haiku. When the reviewer spawns them, all of these run on Haiku by default:

- A subagent with `model: inherit` or with no `model` field.
- The built-in Explore, Plan, and general-purpose subagents.
- A fork.